**Q: I've run plenty of automation tools, and I usually let them roam the web freely. Our Enterprise org has browser use enabled in Cowork. Should I restrict where Claude goes?**

You should limit Claude's browser and web access to trusted sources. In Cowork on Team and Enterprise plans, Claude can open websites in a browser built into the desktop app or in your own Chrome, depending on what your organization has enabled. Internet access is one of the two reasons Cowork carries unique risks, and its agentic nature is the other. Model training and content classifiers are among Anthropic's safety measures, but the risk of a prompt injection attack is still non-zero, so keep Claude's browsing to sources you trust.